**`BetaIncompleteContentBlock`**

`BetaIncompleteContentBlock` is a type in the Anthropic Python SDK that the `content_block` of the beta `content_block_stop` streaming event can take. It appears when a block was cut off while `resumption` was enabled, the beta feature that continues a response that stopped at a limit. Version 2.25.0 (2026-12-22) introduced this when streaming began handling incomplete blocks and replayed output.

```python
# event is a beta content_block_stop event
cut_off = isinstance(event.content_block, BetaIncompleteContentBlock)
```